Days spent picking a research problem, followed by years spent working on it, is the typical pattern for scientists as Anthropic's scientific-problem-selection skill describes it. The skill holds that such a lopsided split limits the impact of the work, so it tries to help researchers put more time into making a wise choice. It calls the pattern the "Time Paradox". The skill ships in the Bio-Research plugin on GitHub.